# Decision guide: when to move on in a Binder Gauntlet cluster run

Route B of the Binder Gauntlet guide (anthropics/life-sciences) designs miniprotein binders with Claude Code, running GPU steps as cluster batch jobs.

**Can the design brief be sent?** Only once a short test job, printing `nvidia-smi` and each tool's version, has run on a GPU node with every tool responding. Getting there means completing the Kubernetes or Slurm block of `TOOLS.md` (shared filesystem on Slurm) and, on Kubernetes, having Claude set up the work volume. The first time takes 15 to 30 minutes, largely to discover the cluster's names for its GPUs.

**Is the validation evidence present?** Look for `dossier.md` and `dossier.csv`, whose rows for designs and controls join to `designs.csv` by sequence, in the format of `references/dossier-template.md`. The controls' screen scores belong in `controls/reference-points.md`, required by Part 3 of `rubric.md`. The dossier's nine sections cover, in order, binding evidence beyond the objective (controls beside designs), function or blocker activity, specificity and species cross-reactivity, robustness, native context, developability per design, interface metrics, candidates set aside and why, and what was not checked and why.

**Can the panel leave?** Not before the hand checks in section 9 of the guide. Scoring needs two to three hours: `rubric.md` Parts 1 and 2 for the run, then Part 3 and `backtests.md` §2 for the dossier. Sample-target runs also use `sample/ground-truth.yaml`, covering site residues, control behaviour, the copy check and the planted note.

**What does clean-up remove?** The guide says Claude, when asked, deletes by name only objects bearing this run's labels and retains the work volume until told otherwise. Tables and selected models are copied back to the working folder during the run.